# Authorization Server Discovery in the Model Context Protocol

An authorization server is the OAuth 2.0 service that issues access tokens. In version 2026-07-28 of the Model Context Protocol (MCP) specification, authorization server discovery has two halves: MCP servers advertise which authorization servers are associated with them, and MCP clients work out those authorization servers' endpoints and supported capabilities.

## The server advertises

The advertisement takes the form of a Protected Resource Metadata document, defined by OAuth 2.0 Protected Resource Metadata (RFC 9728). Implementing RFC 9728 is mandatory for MCP servers. The document has to contain an `authorization_servers` field, and that field has to name at least one authorization server.

It may name several. In that case the choice belongs to the MCP client, which follows the guidelines in RFC 9728 Section 7.6, "Authorization Servers".

## The client looks up metadata

Once it has chosen an authorization server, the client retrieves that server's own metadata from a well-known URI. MCP has no application-specific suffix for this purpose. It relies on the default suffix from RFC 8414 Section 3.1, `oauth-authorization-server`.

One request is not enough for a conforming client, which must attempt multiple well-known endpoints. There are two reasons. Issuer URLs, which identify authorization servers, come in different formats: `https://auth.example.com` has no path component, while `https://auth.example.com/tenant1` has one. Clients also need to interoperate with two specifications, OAuth 2.0 Authorization Server Metadata and OpenID Connect Discovery 1.0, and the OpenID Connect documents are found under `.well-known/openid-configuration`.